**Two things that stop a client from reading events**

A tool that takes a long time and a prompt that waits for someone to type have the same effect when they sit inside the event loop: new events go unread until they finish. In a Claude Managed Agents session where the agent keeps issuing calls during that time, those calls wait too. Move lengthy tool work into the background, and in a chat client read the user's input separately from the loop. Both rules apply to sessions created with async tools (`async_tools={"type": "enabled"}`).